JSON output and strict tool use, two forms of Claude structured outputs, each have their own `stop_reason` that permits parsing: `end_turn` for JSON output and `tool_use` for a strict tool's input. After any other stop reason, the output might not match the schema. This Python check handles JSON output, where `response` is the result of `client.messages.create` with a schema in `output_config`:

```python
if response.stop_reason == "end_turn":
    texts = [block.text for block in response.content if block.type == "text"]
    print(json.loads(texts[-1])["name"])
else:
    print(f"No usable output: {response.stop_reason}")
```